**Timeline: the analysis tool in Claude.ai**

**October 24, 2024: launch.** Anthropic introduced the analysis tool as a built-in feature of Claude.ai. It enabled Claude to write JavaScript code and then run it, so that Claude could process data, conduct analysis and produce real-time insights. Anthropic tied the release to the coding and data skills of Claude 3.5 Sonnet.

**October 24, 2024: availability and setup.** All Claude.ai users had access to the tool at launch, and it was offered as a feature preview. Users could turn the preview on by logging into Claude.ai. Clicking their own name in the bottom left corner let them manage all of their feature previews, the analysis tool among them.

**November 5, 2025: replacement announced.** A little over a year after the launch, Anthropic added an update to its announcement. It read: "The analysis tool is being replaced by more powerful code execution capabilities." The update described the replacement as in progress on that date.

According to the same update, code execution can run all the same analysis as the analysis tool. Anthropic listed three further abilities:

- It can generate downloadable files, with spreadsheets, CSVs and reports given as the examples.
- It can create visualizations.
- It can handle complex multi-step workflows.

The October 2024 entries describe how the feature worked at launch, while the November 2025 entry records what Anthropic said was taking its place.